Approving or denying a request to start captions is left unimplemented in the captions example from the Zoom plugin for Claude (Windows Meeting SDK). The code logs "Caption start request received" and leaves the comment "Host can approve or deny here" to show where the host's decision belongs, without using the `ICCRequestHandler*` argument it is given. That placeholder sits in the listener method `onStartCaptionsRequestReceived`, declared as follows:

```cpp
virtual void onStartCaptionsRequestReceived(
    ZOOMSDK::ICCRequestHandler* handler
) override;
```